**The `date` parameter of List User Activity**

On the Claude API's beta endpoint `GET /v1/organizations/analytics/users` (Claude Enterprise plan, `read:analytics` key scope), `date` picks the single UTC day to report on. It is written as YYYY-MM-DD and cannot be earlier than 2026-01-01. Data typically becomes available after a 1-day lag, though the lag varies by query. If the date is too recent, the error names the latest available day. Figures may also be revised by a few percent over the following days.

```http
GET /v1/organizations/analytics/users?date=2026-04-15
```